# Design note: what MCP SEP-1046 left open about JWT Assertions

**Context.** SEP-1046, created on 2025-07-23, proposed allowing the OAuth client credentials flow in Model Context Protocol (MCP) authorization for connections between machines. Following OAuth 2.1 patterns, it marked an asymmetric method as RECOMMENDED: JWT (JSON Web Token) Assertions as defined in RFC 7523.

**Unspecified parts.** The recommendation came without a complete profile. Two questions had no answer in the proposal:

1. How should the contents of the JWT be populated?
2. How is the client's JWKS (JSON Web Key Set) URI discovered, so that the JWT can be validated?

The omission was intentional. SEP-1046 said that specifying both would be beneficial in future iterations, and it held off until other RFCs able to define such profiles had matured.

**Extension points.** The proposal kept room for those profiles and named a candidate for each question. WIMSE Headless JWT Authentication was cited for specifying JWT contents. Client ID Metadata was cited for specifying the JWKS URI.

**Practical consequence.** SEP-1046 drew the conclusion itself. With the JWT details unspecified, implementers under pressure to deliver quickly would most likely turn to client secrets, which enjoyed wide support, while JWT Assertions stood for the direction MCP authorization would take over the longer term.

**Caveat.** These points describe the design as accepted. SEP-1046 is a Final proposal that is not updated when the protocol changes, and the current MCP specification with its changelog determines what is required of a JWT Assertion implementation.